Voice mode in the Claude apps works best on a stable internet connection. If spoken responses sound choppy or cut out, check the connection, close other apps that may be using significant system resources, and make sure the device has enough battery, because voice processing uses more power than text. If Claude stops responding altogether, see whether you have reached your usage limits, try leaving voice mode and entering it again, and confirm that the connection is stable.